Jonas keeps a text file of reminders that he pastes into Claude before each forecast for his engineering consultancy: how far the optimistic and pessimistic cases should move, and how the memo should be laid out. Some months he forgets to paste it.

A skill replaces that file. It is a saved version of a task that runs with his own standards. Jonas first tells Claude his rules for the forecasting task, such as his scenario sensitivities and memo format, which takes a few minutes of conversation. Then he asks:

```
Make what we've done in this task so far into a skill called /forecast-scenarios.
```

He reviews the resulting skill and saves it if Claude hasn't already done so. From then on, `/forecast-scenarios` runs with his standards.